Static analysis passed, yet a PHP quiz generator for driving schools dies with `UnhandledMatchError` on its first request to Claude. The team had just moved to the PHP SDK for Claude API version `2026-10-21`, and the failing line passes the text first and the speaker second, without argument names.

The order of `MessageParam::with()` changed: `role` now comes first. PHPStan gives no warning about the `UnhandledMatchError` that the old order causes. When `content` is a list, or `role` is an enum case, the old order produces a `TypeError` instead.

There are two fixes. Swap `content` and `role`, or call `with()` on the class for the role, which has no `role` parameter.

```php
// Before
MessageParam::with('Hello, Claude', 'user');

// After: swapped
MessageParam::with('user', 'Hello, Claude');

// After: the role's class
UserMessageParam::with('Hello, Claude');
```

Calls that use named arguments can stay as they are.